`CLAUDE_CODE_DISABLE_ATTACHMENTS` is a Claude Code setting whose allowed sources were narrowed in version 2.1.290. It can still be set from the shell, from user settings and from managed settings. A repository can no longer set it through either of these two files:

```
.claude/settings.json
.claude/settings.local.json
```